Switching models, rewriting the system prompt or altering the tool list after a conversation has been summarized does not make the summary unusable. The new model only has to support the beta `compact-2026-09-04`. What a different `system` or `tools` value puts at risk is the thinking in the unsummarized turns that follow the summary, which can become invalid, and that is the whole cost. The portable piece here is the `compaction` block returned by on-demand compaction in the Claude API.